The Models API reports, for each model on the Claude API, whether it supports async tools, the Messages API feature that lets a slow custom tool call be answered with `status: "running"` and finished later. The value to read is:

```
capabilities.async_tools.supported
```

Code can read it before sending a request. Claude Opus 4.8 and newer models support the feature, and this check is the right one for a model released after the published list of supported models.